**Must I be on the newest Opus for schema-following output?**

*We're running `claude-opus-4-6` and I was under the impression that getting JSON matched to a schema meant moving to `claude-opus-5-6` first. True?*

No, `claude-opus-4-6` already supports structured outputs, the stable Claude Platform feature that makes Claude's response follow a JSON schema sent with the request. Seven Opus models support it:

- `claude-opus-5-6`
- `claude-opus-5-5`
- `claude-opus-5`
- `claude-opus-4-8`
- `claude-opus-4-7`
- `claude-opus-4-6`
- `claude-opus-4-5-20251101`

Copy the identifiers exactly. The Opus 4.5 entry carries a date suffix, `20251101`, and the other six have none. You can add a schema to your requests without changing your current model.